A `400 invalid_request_error` on a request that forces a consultation through the advisor tool (beta, Claude API) has two causes to check. The request may set `thinking: {type: "enabled"}`, which is manual extended thinking rather than adaptive thinking, or the executor, the model running the task, may be one that rejects forced tool use. When neither applies, the executor can be made to call the advisor model with the setting below. Java and PHP call the parameter `toolChoice`, while C# and Go call it `ToolChoice`.

```json
"tool_choice": {"type": "tool", "name": "advisor"}
```